**Our users already clicked Allow once. Why is the consent dialog back after we edited our bootstrap config?**

Claude Desktop records approval per delivered value, so one click doesn't cover everything your bootstrap server sends in the future. If the server, which is the HTTPS endpoint returning each user's configuration, later changes a value that the user approved, the **Apply settings from your organization?** dialog appears again. Changing an approved `inferenceCredentialHelper` would do this on any device where the consent prompt is active.

Entries in `managedMcpServers` and `allowedPluginMarketplaces` are grouped: a single approval covers all of an entry's executable-related fields as a unit. By default the prompt applies where `bootstrapUrl` came from a local configuration file or user-scope registry policy.